# Timeline: dated observations of preserved thinking on the Claude API

Preserved thinking is the replay of a model's signed `thinking` blocks in later requests. The API tests each replayed block twice: the model check asks whether the current model can read it, and the prefix check asks whether the conversation before it is unchanged. The `prefix_mismatch_behavior` setting (`"error"` or `"drop_block"`) governs the second test.

**2026-09-03.** Claude Fable 5.1's blocks, sent to Claude Opus 5 or Claude Fable 5, did not cause a 400 in either mode. The API left them out of that one call, did not bill their tokens, and did not alter the client's `messages` array.

**2026-09-23.** Claude Opus 5.5 was seen running the same prefix check as Claude Fable 5.1. An edited history produced a 400 in `"error"` mode, a `prefix_binding_mismatch` drop in `"drop_block"` mode, and a `thinking_mismatch_allowed` entry with the field unset.

**2026-09-29.** Claude Sonnet 5.5 gave the same three results.

**2026-10-14.** A move from Claude Sonnet 5.5 to Claude Opus 5.5 returned `input_transformations` as `[]`, which means that the earlier blocks were kept.

**2026-11-25.** Claude Opus 5.5 to Claude Fable 5.2 also returned `[]`.

Two standing rules help in reading these entries. First, an upgrade to Claude Fable 5.1 from Claude Opus 5, Claude Fable 5 or another earlier model it reads returns `[]` as well and needs no client change, though the kept blocks count as input tokens. Second, "downgrade" means any move to a model that cannot read the blocks. Claude Fable 5.1 to Claude Opus 5.5 qualifies, and so does Claude Opus 5.5 to Claude Sonnet 5.5: the blocks are dropped as `model_binding_mismatch`, and the status is 200 in both modes.